**Session maintenance that unfinished runs can block**

Reconfiguring a session, archiving a thread and removing a session all depend on whether background work has finished in Claude Managed Agents (beta). With a workflow run (one execution of an agent-written workflow program) still open, changing the session's `agent` always fails. Archiving that run's thread fails too, except when the server archived it earlier. Archiving or deleting the whole session is the uncertain case, because it can go through or be rejected. These refusals come back with status 400, and the value to look for in `error.details.error_code` is `"workflow_run_open"`.